**Is there a way in Claude Code to lay out a sequence of agent steps and then run it as a plan?**

That describes Workflows, which became available in Claude Code on May 28, 2026. Workflows let you define and run multistep agentic plans. The feature arrived as a research preview.

A separate Claude Code change on the same date is relevant if your jobs take a long time: Auto mode was expanded to more users for long-running tasks. The expansion was to more users, which does not necessarily mean every user. The Claude Code documentation at https://code.claude.com/docs covers both Workflows and Auto mode.